**Applying Anthropic's attack surface method without running the code**

A developer who wants the method from Anthropic's research post "Using Claude to reduce the attack surface of code" applied to a repository can get a version that works by reading alone. That version omits the checks in the method that require building and running the code. Vulnerability hunting is also outside its job, so a scan is still needed for that purpose. The feature is called the attack surface analysis, and it ships in the Claude Security plugin for Claude Code.